**Q: I'm putting Zoom OAuth tokens in a column on my users table. Can they go in as they are?**

They should be encrypted first. The OAuth token lifecycle guide in the partner-built Zoom plugin, which Anthropic's knowledge-work-plugins GitHub repository hosts, lists "Encrypt Tokens at Rest" as a best practice and marks plain-text storage as wrong. Its example encrypts the access token with a key and writes only the encrypted value to the database:

```javascript
const encrypted = encrypt(access_token, CIPHER_KEY);
await db.query('UPDATE users SET token = ? WHERE id = ?', [encrypted, userId]);
```

The pattern it rejects is the same query with the raw `access_token` passed in place of `encrypted`. For the strength of the encryption, the guide gives AES-256 as the minimum.